An AWS administrator, Lars, is tidying IAM roles. He wants to know which edition of Anthropic's setup instructions each connected bucket's role names came from, and why some buckets show no answer.

The attribute he needs is `setup_template_version`, a string on each item of the `anthropic_beta_external_storages` data source in the Anthropic Terraform provider (public beta). It gives the version of Anthropic's setup template whose IAM role names the storage was found to use at activation. The value reflects what was found at that moment. It is null if no version was recorded, as happens for External Storage that is not yet activated or is not on S3.

```hcl
output "template_versions" {
  value = {
    for s in data.anthropic_beta_external_storages.all.items :
    s.id => s.setup_template_version
  }
}
```

A null in this output means only that no version was recorded.